A publisher dissolved its research team, and one claude.ai project should no longer carry a team label. The developer goes looking for a delete call.

For Claude Enterprise project tags, removal is an update through the beta Admin API: set the tag key, the label's category, to `null`, which is `None` in the Python SDK.

```python
client = anthropic.Anthropic()

project_tags = client.beta.organization.apps.projects.tags.update(
    "claude_proj_01KGp4eZNug9ri4kE35RSppq",
    tags={"team": None},
)
```

The response holds the tags that remain on the project. One condition deserves a check first: if the tag key or the value is archived, the removed tag can't be set again. Also, usage that occurs while the project has no `team` value stays untagged in reports, even if a value is set later.